Rule R7 in the English language arts (ELA) reference of Anthropic's `k12-lesson-differentiation` skill says a real above-level extension requires at least one of six types. They are author's craft analysis (why the author made a choice and what effect it creates), perspective shift, cross-text synthesis with a second text, structural insight (a generalization about genre, structure or author strategy), an open generative task, and forward-standard preview (a real conceptual element from a higher-grade ELA standard, not just its vocabulary).